**`group_by[]=actor` on its own returns three kinds of rows**

`group_by[]=actor` splits results of the beta Usage and Cost Analytics API by the identity behind each request. Used without a filter, it returns user rows, rows for non-user identities, and an `actor: null` row for unattributed usage. To match the one-row-per-user output of the legacy Claude Enterprise `user_usage_report` and `user_cost_report`, add the actor type filter:

```
group_by[]=actor&actor_types[]=user_actor
```